Farah's Claude Code plugin connects to a remote MCP server, and she uses a `headersHelper` script for that connection. She expected the script to see the token that users saved when enabling the plugin, but printing its environment showed no such value.

Claude Code doesn't deliver `userConfig` values, the options a plugin prompts for, to a `headersHelper`. Writing `${user_config.api_token}` in that field makes the component fail with an error, since the field goes through a shell that would re-parse the substituted text. The environment offers no route either. The helper receives `CLAUDE_PLUGIN_ROOT`, `CLAUDE_CODE_MCP_SERVER_NAME`, and `CLAUDE_CODE_MCP_SERVER_URL`, but no option values such as `CLAUDE_PLUGIN_OPTION_API_TOKEN`.

Farah's helper script has to obtain the token on its own. It can still use the three variables it does get, for example to locate bundled files or tell which server it is serving.